**Next sprint adds file uploads to our non-promptable Claude tool. Small change, so no reclassification needed?**

It does need one, and before you make the change. Accepting a new kind of content, such as file uploads or links, is a trigger for classifying an offering again on Claude Platform. So is adding a chat box, a custom instructions field, or an API. All of these alter what end customers (your own customers) can enter.

Ask the two classification questions about the planned version: can end customers tell Claude what to do in their own words, and can they get back whatever they ask for? Yes to both makes it promptable. An enforced no to either keeps it non-promptable.